**Should my MCP server answer `tasks/input_response` with the finished tool output?**

No, it should send an acknowledgment. Under the persistent (Task-based) workflow of MCP proposal SEP-2322 (Multi Round-Trip Requests, created 2026-02-03), a successfully received message gets a `JSONRPCResultResponse` that includes the `taskId`, and an error gets a `JSONRPCErrorResponse`. The success case looks like this:

```json
{
  "id": 4,
  "jsonrpc": "2.0",
  "result": {
    "_meta": {
      "io.modelcontextprotocol/related-task": {
        "taskId": "echo_dc792e24-01b5-4c0a-abcb-0559848ca3c5"
      }
    }
  }
}
```

The server can then finish the task using the provided input, and the task status changes to working. Later protocol changes are in the current MCP specification, not in this Final SEP.